**Q: I gather the k12-lesson-differentiation skill has Claude choose blocks by what the content is rather than by appearance. Is that accurate, and how does it play out?**

That is accurate. Anthropic's k12-lesson-differentiation skill tells Claude to pick `differentiation.json` blocks by what the content is, not how it should look. A numbered sequence, such as procedure steps, is a `list` with `ordered: true`. Two to four parallel items of roughly equal length are `cards`, which are never used for long or unbalanced items. Term/definition pairs go in a `table` without `headers`, while real tabular data with column labels goes in a `table` with `headers`. Student writing space is a `workspace`, with size `small`, `med` or `large`, or a grade-banded default.